**Q: A colleague told me every Plugins API call fails unless it carries the `ce-plugins-2026-09-01` beta header. Do I have to send it?**

You don't. On Claude Plugins API requests such as Create Plugin (`POST /v1/organizations/plugins`), this header is accepted but not required:

```
anthropic-beta: ce-plugins-2026-09-01
```

A request that leaves it out must send the `anthropic-version` header.

The choice does affect the response. A Plugin object includes `content_scan`, the result of scanning the served version's content, and that scan has a `reason` field. With the beta header, each `reason` value comes back with hyphens in place of underscores: you get `credential-exposure` where you would otherwise see `credential_exposure`. Code that matches on those strings needs the spelling that fits the headers it sends. The Plugins API is for Claude Enterprise organizations only.